# Thinking blocks and the earlier Claude models

When code sends thinking blocks (Claude's reasoning from previous turns) back to the API, the receiving model uses only those it can read. For models that predate the preserved thinking set, the rules form three tiers.

| Receiving model | Producers whose blocks it reads |
| --- | --- |
| Claude Opus 4.8, Sonnet 5, Haiku 4.5, and earlier Opus, Sonnet and Haiku models | Members of this same group only |
| Claude Opus 5 | Opus 5 and the first group |
| Claude Fable 5, Claude Mythos 5 | Each other, Claude Mythos Preview, Opus 5 and the first group |

The first group's blocks are universally portable: every Claude model reads them. Claude Mythos Preview has the tightest outbound rule. Leaving it preserves the reasoning only when the destination is Fable 5 or Mythos 5.

Moving to an earlier model can raise a second issue. Only select models accept messages with `role: "system"`, and Claude Opus 4.7 is one that answers them with a 400 error. For such a model, omit those messages from the request and put the instructions or tool changes it needs into that request's top-level system prompt and tools. The stored history keeps the messages.

That rewrite would normally be a concern for the prefix check, which ties a thinking block to the `system`, `tools` and messages that preceded it. On the Claude API, the check skips models without preserved thinking and their blocks, so the temporary change is safe for them. Once the conversation is back on a model that accepts system messages, resend the complete stored history with the original system prompt and tools. Anything else can fail the prefix check and produce a 400 error.